**I hit Ctrl+C on `claude remote-control`. Did I just lose my sessions?**

Most likely not. Stopping the Claude Code Remote Control server makes its sessions unresponsive from your phone or browser, but Claude Code leaves them unarchived under two conditions: no other `claude remote-control` was running in that directory, and you didn't launch this one with `--no-create-session-in-dir`.

Go back to the same directory and run one of these:

```
claude remote-control
claude remote-control --continue
claude remote-control --session-id <id>
```

The plain command serves your sessions again, within 30 days or your `cleanupPeriodDays` setting if shorter; the limit can be about four hours if the server first ran there before v2.1.323. `--continue` restores only the session the server began with, for about four hours. `--session-id` restores only the session you name.